Marisol builds an assistant for a property management firm. It wakes, handles a tenant email, and sleeps, dozens of times a day while the manager is out on site visits. She wants to know what it should remember between those wake-ups.

Anthropic's guide "Building always-on agents" (William Hu, November 13, 2026) lists four types of memory for an always-on agent, meaning one that runs indefinitely as brief runs separated by sleep: user instructions, user notes, past messages, and task progress.

User instructions get special handling. Any instruction the manager gives about how the agent should behave is saved in its own file, and that file is loaded at the start of every run. The reason is that the user won't always be around to steer, so the instructions have to carry over from one run to the next.